**Worked example: a staging release through MCP**

An insurer's customer portal lets Claude Code deploy through MCP tools named `release`, `status` and `rollback`. Exposed this way, the agent's deployment powers are an allowlist instead of a shell script carrying credentials.

The team runs three servers: `deploy-dev`, `deploy-staging` and `deploy-prod`. A rule that allows an MCP tool names the server and the tool but never the arguments, so only separate servers let an allowlist distinguish staging from production. The staging entry in the project's `.mcp.json` looks like this, and the other two use their own URL and token variable:

```json
{
  "mcpServers": {
    "deploy-staging": {
      "type": "http",
      "url": "https://deploy.example.com/mcp/staging",
      "headers": { "Authorization": "Bearer ${DEPLOY_STAGING_TOKEN}" },
      "timeout": 600000
    }
  }
}
```

Claude Code's default gives an HTTP server 60 seconds to start responding, but `status` waits up to five minutes. The `timeout` of 600000 milliseconds allows ten minutes. It also bounds `release` and `rollback`, so it must go up if either can run longer.

The job runs on a push to main:

```yaml
- name: Release to staging and roll back if it is unhealthy
  env:
    ANTHROPIC_API_KEY: ${{ secrets.ANTHROPIC_API_KEY }}
    DEPLOY_STAGING_TOKEN: ${{ secrets.DEPLOY_STAGING_TOKEN }}
  run: >
    claude -p "Release version ${{ github.sha }} of the claims portal to staging,
    then call status. If the 5xx rate on any endpoint is over 1%, roll back.
    Finish with three lines for the release notes: what you released, what status
    reported, and whether you rolled back."
    --allowedTools "mcp__deploy-staging__release,mcp__deploy-staging__status,mcp__deploy-staging__rollback"
    --permission-mode dontAsk >> release-notes.md
```

Only the staging server's three tools are pre-approved. Since the job holds the staging token alone, the dev and production servers receive no valid token and refuse it.